**Q: I assumed the statement-of-facts version from `/chronology` is the same timeline table with a new title. Is it?**

It differs in both content and form. The statement-of-facts (SoF) variant of the chronology skill in Anthropic's claude-for-legal litigation-legal plugin is produced on request, and it filters the timeline to 🔴 Key events and relevant 🟡 events only. Instead of a table, it presents them as prose in chronological narrative order, serving as the skeleton for a brief's fact section. Each paragraph covers one event or a tightly linked cluster of events and includes record citations.